`page` is the optional query parameter that takes a pagination cursor on both list endpoints of Claude Platform's Rate Limits API. A cursor exists only when `limit`, which ranges from 1 to 1,000, cuts the list short; it then arrives in the response's `next_page` field. Send it back as `page` with the same filters, and keep looping on `next_page` to collect every entry. When `limit` is omitted, the response holds every remaining entry and `next_page` is `null`.